**Boolean fields on `org_domain_sso_enforcement_updated`**

`claudeai_sso_enforced`, `console_sso_enforced`, `previous_claudeai_sso_enforced` and `previous_console_sso_enforced` are the four booleans on the Claude Compliance API activity `org_domain_sso_enforcement_updated`, returned by `GET /v1/compliance/activities`. The first two state whether single sign-on is required on claude.ai and on the Console after the change. The two with the `previous_` prefix state whether it was required on each surface before. In this excerpt, the requirement was added on claude.ai only:

```json
{
  "claudeai_sso_enforced": true,
  "previous_claudeai_sso_enforced": false,
  "console_sso_enforced": false,
  "previous_console_sso_enforced": false
}
```